**Symbolic links and repository paths on a self-hosted runner**

A Claude Code self-hosted runner at `--capacity 1` refuses a session when the path of a repository it pushes to is a symbolic link, and version 2.1.328 made that refusal come earlier on November 19, 2026. A repository's path under the base folder can't be a symbolic link. To have sessions use a named folder instead of that path, the release added an option for `--capacity 1`: `--repository-folder`.